A systems engineer at an insurance broker is tidying up after two teams merged: she needs to inspect one supervision group, change another and retire a third. In the Zoom Phone API such a group is a monitoring group, and a single one is addressed by its `monitoringGroupId`. The Zoom plugin in Anthropic's knowledge-work-plugins repository lists three operations on that path, with the HTTP method deciding what happens:

```
GET    /phone/monitoring_groups/{monitoringGroupId}   getMonitoringGroupById
PATCH  /phone/monitoring_groups/{monitoringGroupId}   updateMonitoringGroup
DELETE /phone/monitoring_groups/{monitoringGroupId}   deleteMonitoringGroup
```

She fetches the first group by ID with `getMonitoringGroupById`, updates the second with `updateMonitoringGroup`, and removes the third with `deleteMonitoringGroup`. Updates use PATCH; the inventory shows no PUT for a monitoring group. Each request goes to the base URL `https://api.zoom.us/v2`.